Luis is new to kindergarten, and his instinct is to explain the science first and then pass out a worksheet. He asks how the opening half of the lesson should go.

The K–2 science structure in the `k12-lesson-plan-creation` skill, from Anthropic's anthropics/k12-teacher-skills repository, reverses both habits. In Launch Phenomenon (5–10 min), the teacher shows or does something that students can observe, touch or watch, and does not explain it. The teacher asks "What do you notice? What do you wonder?", records the observations and questions, and posts the lesson's driving question in simple language. In the hands-on Investigation (15–20 min), students observe, sort, measure or build to generate concrete data or observations about the phenomenon. Instructions are brief, visual and modeled. Students record through drawing and simple labels, not fill-in-the-blank worksheets.